**Q: Caching is already on for my ticket-triage bot, which also loads a GitHub MCP server. Is there anything left to squeeze on the input side?**

Two levers remain on Claude Platform. The first is input trimming, which means removing tokens the task doesn't need. In Anthropic's tests it took a further 21% to 26% off a small triage agent's bill.

The second is tool search, which lets you defer tool definitions. It saved 20% when a GitHub MCP server's toolset was deferred, which resembles your setup, and 45% when 500 tool definitions were attached. Tool search has no quality cost for tools the task never needs.

Neither change should affect your response times, since both were latency-neutral. These figures come from Anthropic's workloads, so measure your own bot as well.